**`OnlyNamedRolesMayRemove`**

`OnlyNamedRolesMayRemove` is a Deny statement in the trust policy of the transcripts and review roles, as defined by the Enterprise Frontier Safeguards (EFS) Terraform file for a customer-held Amazon S3 bucket on Claude Platform. It refuses `sts:AssumeRole` when the `sts:SourceIdentity` value equals the role's removal identity and the principal's ARN is not one of the named removal callers.

```hcl
{
  Sid       = "OnlyNamedRolesMayRemove"
  Effect    = "Deny"
  Principal = { AWS = "*" }
  Action    = "sts:AssumeRole"
  Condition = {
    ArnNotEquals = {
      "aws:PrincipalArn" = each.value.removal_callers
    }
    StringEquals = {
      "sts:SourceIdentity" = each.value.removal_identity
    }
  }
},
```